`compact-2026-01-12` is the Claude API beta flag tied to `BetaCompact20260112Edit`, the compaction edit type in the Anthropic C# SDK. It is the wrong flag for context editing with `BetaClearToolUses20250919Edit`. A request using that context editing type goes through `client.Beta.Messages.*` and lists a different value, `context-management-2025-06-27`, in its `Betas` property.

```csharp
// For BetaClearToolUses20250919Edit (context editing)
Betas = ["context-management-2025-06-27"]

// For BetaCompact20260112Edit (compaction)
Betas = ["compact-2026-01-12"]
```